**Q: A friend at another company has a Settings > Memory page in Claude, but on my Team account Memory sits under Capabilities. Why the difference?**

Your organization is on the older version of the feature. A small number of Claude Team and Enterprise organizations still use the legacy memory from chats experience, and seeing Memory in Settings > Capabilities is the sign of it. Your friend's Settings > Memory page means that they have the new memory experience.

The difference affects where memory works. Legacy memory applies to chats on the web, Claude Desktop and Claude Mobile, and it is not currently available for Cowork. On the new experience, Claude can carry remembered context from chats into new conversations and Cowork tasks.